**Pushes that edit GitHub Actions files can be rejected**

If a Claude Code cloud session uses the GitHub CLI token sent by `/web-setup`, certain pushes may be refused by GitHub, for example ones that modify GitHub Actions workflow files. This risk exists when the token is short of one scope, which `/web-setup` warns about while still letting you proceed. To fix it, run the shell command below and repeat `/web-setup` inside Claude Code afterward:

```bash
gh auth refresh -s workflow
```

The scope it adds is `workflow`.